Token revocation (RFC 7009) is the standard that the revocation endpoint of Claude Platform OAuth (beta) follows. That endpoint is `https://auth.claude.com/v1/oauth/revoke`. Besides a token, it accepts the ID of a connection (the record of a link to your app) or the ID of a user profile (the record in your organization that stands for a customer). The matching parameters are `token`, `connection_id`, and `user_profile_id`.